A developer who wants a browser agent with no script execution has two routes to close. In the browser toolset class (beta, Claude's Python and TypeScript SDKs), the obvious route is the `javascript_exec` action, which is off by default. The second route is navigation: a URL can itself carry code that executes in the open page, and the off setting has no effect on it. Closing that route falls to the driver, the component that controls the browser, which has to reject any `navigate` call whose URL uses `javascript:`.